**Decision guide: which `srt-proxy` flags does a host need?**

`srt-proxy` is the standalone HTTP proxy from Anthropic's Sandbox Runtime. An embedding host starts it, together with a decider process that approves the requests it forwards. A typical starting point uses fd 3 for the lifeline, fd 4 for the listening socket, fd 5 for the decider socket and fd 6 for the CA pipe:

```sh
srt-proxy --lifeline-fd 3 --listen-fd 4 --decider-fd 5 --ca-fd 6 \
  --strip-response-header set-cookie set-cookie2
```

**Should some response headers stay hidden from the client?** Name them after `--strip-response-header`, as the command does for the two cookie headers. They are never passed back.

**Is this a development or test run?** `--listen <host:port>` can stand in for `--listen-fd`. It accepts loopback only: `127.0.0.0/8`, `[::1]` or `localhost`.

**Must that listener bind a non-loopback address?** Such an address, or an empty host written `:PORT`, is refused at start-up without `--listen-any-interface`. Weigh the cost first: no authentication guards the listener, so anything able to reach the port can use the proxy, as a stderr warning states. A host that passes `--listen-fd` owns its socket, and the flag does not affect it.

**Does traffic have to leave through another proxy?** `--parent-proxy <url>` takes an `http://` or `https://` URL and routes all allowed requests through it, none directly. If that parent expects a bearer token, store it in a regular file and pass `--parent-proxy-token-file <path>`. The parent must then use `https://` or be on loopback.

**Does the decider need to set headers on plain-HTTP requests?** Only `--plaintext-header-set` lets its allow verdicts do so. The default is off, so that no credential is ever sent in cleartext.